**The main session's jobs in a round**

The main session handles the quick work in every round of `/claude-api hillclimb`, the edit-and-rescore loop for Claude-powered apps. Ahead of the eval run, it applies the change and writes `vN/change.*` for that round. Once the run's output has been verified on disk, it regenerates `report.html` using the report builder, in either its full or lite form. None of these tasks goes to a subagent, because the analyzer is the loop's only one.